A web developer needs a plain background loop for a landing page, where extra polish would go unnoticed, and she also wonders whether any related model handles edits at a set price. The QuickDesign skill, which covers the @quickdesign/cli tool, lists two siblings of Kling 3 Pro that fit these questions. `kling-3-standard` is cheaper and suited to simpler animation; the skill says to use it for loops where the quality bump of Kling 3 Pro isn't worth it. That matches her background loop. `kling-o1-edit` is an edit operation with a fixed cost of 64cr, and the skill describes it as niche use. She can see how the Kling models compare on price with this command:

```bash
quickdesign cost --category video | grep kling
```